**Five form fields that yield an Entra access token on AKS**

A pod on AKS (Azure Kubernetes Service) that performs the Entra exchange itself, before calling the Claude API, sends these values as form data:

- `client_id`: the value of `AZURE_CLIENT_ID`
- `grant_type`: `client_credentials`
- `scope`: `api://<APP_ID>/.default`, where `<APP_ID>` is the audience app registration's client ID
- `client_assertion_type`: `urn:ietf:params:oauth:client-assertion-type:jwt-bearer`
- `client_assertion`: the text of the file at `AZURE_FEDERATED_TOKEN_FILE`

The POST goes to `https://login.microsoftonline.com/<AZURE_TENANT_ID>/oauth2/v2.0/token`. Read the Entra token from `access_token` in the JSON that comes back.